Comparing her notes before and after her university moved Claude Desktop from a cloud provider to Claude Enterprise, Amara, a research coordinator, spotted gaps: her standing directions to Claude were absent, and so was one older note.

Where Anthropic has turned on memory migration for an organization, the word-for-word copy from Claude (third-party), the app on the cloud provider, skips some items on purpose. Among other things, it leaves out:

- the user's **Instructions for Claude**
- a note with the same name as one already in Claude Enterprise on that computer
- memory that Claude can't confirm belongs to the organization
- the memory of a project whose memory Claude Desktop has already started to move to the user's Claude account

Personal instructions that the account doesn't have yet migrate through **Add instructions** in **Settings > Privacy > Import**.